# Field Guide to Stop Reasons in Sessions That Run Workflows

Every `session.status_idle` event in Claude Managed Agents carries a `stop_reason`. This guide covers sessions with workflow runs, the background executions of multi-agent programs that an agent writes. The feature is in beta (`managed-agents-2026-04-01`) on the Claude API, Claude Platform on AWS, and Claude Models on Google Cloud (Anthropic managed).

| `stop_reason.type` | What an event loop does |
| --- | --- |
| `end_turn`, a run still open | Keep reading. |
| `end_turn`, no run open, not caused by your own request | Stop; the work is done. |
| `requires_action` | Keep reading. |
| `budget_reached`, `retries_exhausted`, `refusal` | Handle in your own code. |

The loop also exits on `session.status_terminated`.

**`budget_reached`.** The session can report this while a run is open, because a paused run doesn't keep the session `running`. Treat the work as incomplete until that run ends.

**`retries_exhausted`.** An error failed the agent's turn. Either the retries ran out, or the error can't be retried, as with a billing failure. Two situations keep this from being final. A run might still be running. Or a run ended and the agent hasn't read its result, in which case the server opens a new turn unprompted and the session goes `running` again, so wait for the next idle. A loop that exits immediately on this reason can miss that turn.

When the session stays idle instead, the `session.error` event that came before the idle holds the cause. Fix it, then send a `user.message` or read each run's `result` directly.